**How to start work with the Mintlify plugin**

These steps follow the usage instructions in the Claude marketplace listing for the Mintlify plugin, which helps Claude work on documentation sites built with Mintlify.

**1. Ask for a Mintlify task.** The plugin's skill activates automatically when a user asks Claude for help with any Mintlify task. The listing suggests these prompts:

- "Update the quickstart guide based on this user feedback"
- "Set up a changelog"
- "Use the mint CLI to get recent user comments and identify any pages to update."

**2. Open a live editing session to see changes as they happen.** The opening prompt for a live session is:

```
check out my Mintlify project
```

Claude authenticates and then opens a preview, where the user can watch changes render in real time.

**3. Request the changes.** The listing's key capabilities for the plugin include four kinds of work:

- creating and editing pages with correct MDX (the page format) and component syntax
- restructuring navigation
- updating site configuration
- opening pull requests with the changes

A session might therefore begin with "check out my Mintlify project", continue with a request to update the quickstart guide from pasted user feedback while the preview shows the result, and end with a request that Claude open a pull request containing the edits.